**`zoom/videosdk-linux-raw-recording-sample` and related Zoom Video SDK for Linux links**

`zoom/videosdk-linux-raw-recording-sample` is the GitHub repository that the Zoom plugin's Video SDK Linux reference names as sample code, at https://github.com/zoom/videosdk-linux-raw-recording-sample. The Zoom plugin is a partner-built Claude plugin in Anthropic's knowledge-work-plugins repository. Alongside the sample, that reference points to https://developers.zoom.us/docs/video-sdk/linux/ as the official docs and to https://marketplacefront.zoom.us/sdk/custom/linux/ as the API reference. It also lists the developer forum at https://devforum.zoom.us.